One backend developer maintains an apartment rental site, and she has been asked to estimate a custom-trained model for screening listings. The estimate already includes a new hire and servers, and the listing rules are due for a rewrite next quarter.

Those costs are typical. Traditional machine learning (ML) moderation requires significant engineering resources, ML expertise and infrastructure spending, and once established it is laborious and data-intensive to change. Claude fits this team on both counts. A sophisticated moderation system built on Claude can be operational in significantly less time and at a much lower cost. When policies are changed or extended, Claude adapts without extensive relabeling of training data. The developer writes example listings that should and should not be flagged, derives a list of moderation categories from them, and puts those categories in a prompt. Next quarter's rewrite means revising the categories and prompt.